A principal has seen young readers glance at the illustration or the first letter and guess at a word. Before her primary teachers use an AI planner, she asks whether its lessons would encourage that habit.

The English language arts reference of the `k12-lesson-plan-creation` skill, included with Claude for Teachers, lists three non-negotiables for K–2 lessons. The first answers her directly: no three-cueing, meaning no picture, context or first-letter guessing to identify words. The second concerns what children practice on: phonics practice uses decodable text, not leveled or predictable text. In the skill's full literacy block, decodable practice means connected text using only patterns already taught plus known high-frequency words. The third is that the read-aloud is instructional, built on complex, content-rich text chosen deliberately.